**`animation-delay` and the page-load moment**

Staggering elements with `animation-delay` lets a page reveal its content in sequence as it loads. One carefully orchestrated load of this kind creates more delight than micro-interactions scattered across the interface, although animation is still wanted for effects and micro-interactions. For plain HTML the priority is CSS-only solutions, and for React it is the Motion library when available. This guidance reaches Claude through the Motion bullet of `<frontend_aesthetics>`, Anthropic's sample system prompt accompanying its frontend advice for Claude Opus 4.5 and Claude Opus 4.6.